**Sending a finished file to the company's document server**

Kwame, a project coordinator, has Claude draft reports in Claude Desktop on 3P (third-party), then saves each one and drags it into the company's document system by hand. That system is already connected as a managed MCP server.

His administrator can enable `mcpFileUploadsEnabled` ("Allow file uploads to managed MCP servers"), a boolean available since version 19.28495.0. It lets Claude send a session's files to managed MCP servers that accept uploads, and it covers the `http` entries of `managedMcpServers`.

```json
{
  "mcpFileUploadsEnabled": true
}
```

Files travel only to the server's own host or to a host that `allowedEgressHosts` names with no wildcard. If the system stores uploads on a second host, that host must be listed without a wildcard. The risk to weigh is that servers can keep the files.